**Which MCP App principle covers which behavior**

An interface in a Claude chat that copes well with changing sizes, phone viewports, and varied accessibility needs meets the MCP App principle called Adaptive. Picking up the surrounding environment's styling and conventions is what Integrated means. Deciding what to show, and when, from the arguments Claude sends to the tool is Contextual. Blending into the dialogue so that users need no new interaction patterns is Conversational. These are the four principles in Anthropic's guidelines for MCP Apps, which are interactive interfaces that appear inside Claude's conversational flow.